**A Stable MCP extension is still off by default**

Developers have to opt in explicitly before a Model Context Protocol (MCP) extension is active. Maturity makes no difference here: an extension under `specification/stable/` starts out disabled just as one under `specification/beta/` or `specification/experimental/` does. The autonomy that SDKs received from SEP-2133 is likewise unchanged by the introduction of stages. Both points are stated in SEP-3392 (Extension Lifecycle), created 2026-09-25.